# Anatomy of a Signed Inference Hooks Delivery

Three headers let an AI security server confirm that a request came from Anthropic. They follow the Standard Webhooks specification and accompany the signed requests that Inference hooks, a Claude Enterprise feature, send for an allow or deny verdict. Anthropic writes the names in lowercase. Proxies may re-case them, so lookups must be case-insensitive.

`webhook-id` identifies one delivery and has the same value as `request_id` in the body. It has two jobs: the server uses it as an idempotency key, and it opens the signed payload.

`webhook-timestamp` gives the signing time in Unix seconds, written as a decimal string. Suppose the server's clock reads 1767225600. A header of `1767225290` is 310 seconds behind and is rejected, since the limit is 300 seconds. The value `1767225910` is rejected as well, because the limit also applies to future times.

`webhook-signature` carries one or more `v1,<base64>` values separated by spaces. Each is an HMAC-SHA256 of the ID, a period, the timestamp, a period, and the body bytes exactly as received, before any JSON parsing or re-encoding.

In Python, with the three header values in `message_id`, `timestamp` and `signatures` and the raw bytes in `body`:

```python
key = base64.b64decode(secret.removeprefix("whsec_"), validate=True)
payload = f"{message_id}.{timestamp}.".encode() + body
expected = b"v1," + base64.b64encode(
    hmac.new(key, payload, hashlib.sha256).digest()
)
valid = any(
    hmac.compare_digest(expected, candidate.encode())
    for candidate in signatures.split()
)
```

One match is enough, and `hmac.compare_digest` makes the comparison constant-time. Both operands are bytes because the function raises on non-ASCII strings. A complete verifier also returns `False` for missing headers, a non-integer or out-of-tolerance timestamp, an undecodable secret, or an empty key that would let anyone forge a signature. The Standard Webhooks project publishes libraries for most languages as an alternative.